**`CLAUDE_CODE_SESSION_ID` and `CLAUDECODE` for stdio MCP servers**

`CLAUDE_CODE_SESSION_ID` and `CLAUDECODE=1` were added to the environment of stdio MCP server subprocesses in Claude Code 2.1.154 on May 28, 2026. The change was specific to MCP servers of the stdio type, which run as subprocesses. Version 2.1.163 (June 4, 2026) followed up by giving those servers the same `CLAUDE_CODE_SESSION_ID` as hooks and Bash on `--resume`.

```bash
echo "$CLAUDE_CODE_SESSION_ID"
echo "$CLAUDECODE"
```